**Q: For search results in Managed Agents, I figured the text could be an empty string if I only care about citations. Is that allowed?**

It isn't. In the beta Claude Managed Agents API, `BetaManagedAgentsSearchResultContent` holds the text content within a search result as `type: "text"` plus a `text` string, and `text` has a minimum length of 1:

```json
{"type": "text", "text": "An excerpt from the result."}
```

Citations are described by a separate object, `BetaManagedAgentsSearchResultCitations`, which holds the citation settings for a search result. Its boolean `enabled` field says whether citations are enabled for that result:

```json
{"enabled": true}
```